Sofia is designing a database table that tracks every note her real estate app writes to a memory store on Amazon Bedrock. She needs to know what comes back after a note is saved, so that she can choose her columns.

The Claude API's beta Create a Memory endpoint on Amazon Bedrock returns a `BetaManagedAgentsMemory` object, which is a text document at a path inside a memory store. A 200 response has this shape, shown with placeholder values:

```json
{
  "id": "id",
  "content_sha256": "content_sha256",
  "content_size_bytes": 0,
  "created_at": "2019-12-27T18:11:19.117Z",
  "memory_store_id": "memory_store_id",
  "memory_version_id": "memory_version_id",
  "path": "path",
  "type": "memory",
  "updated_at": "2019-12-27T18:11:19.117Z",
  "content": "content"
}
```

Sofia keys her table on `id`, since retrieving, updating or deleting a memory takes its ID. She allows nulls for `content`, which is `null` under `view=basic`, the default on create.